To show what kind of work a pull request to the GitHub repository anthropics/claude-cookbooks contains, its author marks every category that fits by changing `[ ]` to `[x]`. A pull request that refactors code and also updates a dependency would carry these two marks:

```markdown
- [x] Code quality improvement (refactoring, optimization)
- [x] Dependency update
```

The four remaining categories are a new cookbook, a bug fix for an issue in an existing cookbook, a documentation update, and other, which the author describes. All six belong to the Type of Change section of the repository's pull request template.